**Overly comprehensive skills (Agent Skills)**

An overly comprehensive skill is one that tries to document everything about its task, and in Agent Skills it can hurt more than it helps. Two problems follow from the excess. The agent struggles to pick out the instructions that are relevant to the request in front of it. It may also pursue unproductive paths because instructions that don't apply to the current task triggered them. The full body of the skill's `SKILL.md` file loads into the context window when the skill activates, so the agent reads the inapplicable instructions along with the useful ones.